A very large PDF is better handled in parts than held in memory all at once, according to Anthropic's pdf skill in anthropics/skills. Its advanced reference, REFERENCE.md, recommends streaming over loading the whole file. For breaking a big document into smaller files it names `qpdf --split-pages`, and for working through a document one page at a time it names pypdfium2, which can iterate over pages as in this rendering loop.

```python
import pypdfium2 as pdfium

pdf = pdfium.PdfDocument("document.pdf")
for i, page in enumerate(pdf):
    bitmap = page.render(scale=1.5)
```